**Q: I assume Claude Code mods need their own installer, separate from plugins. Is that how it works?**

No separate installer is involved. Mods, the small TypeScript functions that change how Claude Code works, ship inside plugins, so you install and share them the same way as any other plugin. To get one, install a plugin that includes mods from the Claude directory, or run `/plugin` in the CLI. To share a mod you have written, package it in a plugin and submit that plugin to the directory. Mods work in both the Claude Code CLI and the desktop app.